A nightly log summary or a weekly dependency check is recurring work: the same agent, run again whenever a cron schedule says so. On Claude Platform, recurring runs of this kind are supported by Claude Managed Agents, the beta harness that runs Claude as an autonomous agent. The feature to reach for is called scheduled deployments.